`compare.py`, a script in Anthropic's single-agent-loop-kit repository, sets the support-desk example's original router-and-subagents system against its single-loop end state once both have run on the same eval. The example's runbook gives three commands, run from `examples/support-desk`:

```bash
python3 evals/run_eval.py --variant baseline --reps 2
python3 evals/run_eval.py --variant single --app single_loop --reps 2
python3 ../../skill/scripts/compare.py .claude/hillclimb/support-desk baseline single
```

The first command can be skipped if the baseline has already been run. The second points the eval runner at the `single_loop` app and names that run `single`.